**LG CNS Build Factory: planned development**

LG CNS Build Factory is a turn-key software development service from LG CNS that modernizes decades-old enterprise systems, with Claude Code as its engine. In Anthropic's case study, LG CNS said it plans to develop the service into a rigorous, verifiable modernization discipline. The company named three planned investments: deterministic validation through decision-making, automated quality measurement against golden datasets, and a harness that improves itself over time. The harness is the engineering orchestration layer that LG CNS built around Claude Code.